`pinterest-ads` is the Pinterest component of Social Ads by OG, a plugin in the Claude marketplace, and is labelled "Pinterest Ads with Opus Growth". Its listing covers ad accounts, campaigns, ad groups, and ads and shopping ads with their review status. It also names performance and targeting reports, search trends and keyword volumes.